**Compressing only part of a Claude Code conversation**

A Claude Code session may begin with a lengthy setup stretch and then move into implementation you want preserved in full. To condense only the earlier portion, open the rewind menu (double-tap Escape on an empty prompt) and use "Summarize up to here", which covers what came before the checkpoint. In the opposite case, where a recent tangent is taking up room, the later portion is what needs shrinking, and "Summarize from here" handles what follows the checkpoint.